**Where to find instructions for moving a Java project to SDK version 3**

A developer whose Java application uses an earlier release of Anthropic's SDK, and who wants to bring it up to version 3, needs upgrade instructions. Those instructions are published as a migration guide, and that guide lives in the Claude API docs. Following it is the documented route to version 3 of the Anthropic Java SDK, the library whose repository is named anthropics/anthropic-sdk-java.